**Briefing: Rising Academies' Claude-based tools, their reach and their results**

**What was built.** Rising Academies works with communities across Sub-Saharan Africa and has developed two mobile-based educational tools with Claude on the Claude Platform. Rori is a virtual math tutor for students. Tari, newly launched when Anthropic's customer case study appeared, is a support system for teachers. Neither is meant to stand in for schools: they complement existing educational systems by providing additional learning resources through widely used mobile platforms.

**Reach.** The case study reports that the tools had reached over 150,000 students. A large number of students were using Rori across five countries: Ghana, Sierra Leone, Nigeria, Kenya and Rwanda. Teachers had gained 24/7 access to curriculum support and subject matter expertise.

**Evidence.** Researchers from the University of Oxford and JPAL carried out school-based studies of Rori. They found a 0.3 standard deviation effect size in math learning, meaning a difference in outcomes expressed in units of the spread of student results. The case study describes that figure as equivalent to accelerating a year's worth of learning. The finding concerns Rori and math.

**Direction.** At the time of the case study, Rising Academies was expanding Rori to more countries and developing open-ended lessons beyond its core curriculum. Owen Henkel, the organization's Product Manager, said his vision included group chats where "Rori is one member in a conversation with multiple students." The group chats were part of his vision and were not reported as a feature already in use.